# Decision Guide: Adjusting the claude-for-legal M&A Diligence Columns to the Deal

The file `references/ma-diligence-columns.md` belongs to the tabular-review skill of the corporate-legal (Corporate Counsel) plugin in Anthropic's claude-for-legal repository on GitHub. It sets out "M&A Diligence — Standard", the default schema for reviewing a target's contracts on the buyer's side. The schema is meant to be changed. What matters in a given deal comes from the reps in the purchase agreement and from the request list, so the columns serve as a place to begin and are not a checklist. Two questions guide the changes.

**Is the initial screen under time pressure?** If so, cut down. The file's claim is that six columns answer 80% of early deal questions: `counterparty`, `effective_date`, `term`, `change_of_control`, `assignment` and `termination_for_convenience`. It advises running these first and expanding when the deal team has prioritized.

**What kind of target is it?** The file lists common additions for five deal types.

- If the target is tech or IP-heavy, consider columns for source code escrow, open source restrictions, data rights, model training rights and API access.
- If it operates in healthcare or life sciences, consider BAA presence, regulatory filing obligations, FDA correspondence and clinical trial obligations.
- For a government contractor, the suggestions are novation consent requirements, flow-down clauses, security clearance and FAR/DFARS citations.
- In a real estate deal, the usual extras are renewal options, rent escalation, CAM provisions, subordination and estoppel requirements.
- Where the target is a regulated financial business, look at regulatory approval conditions, capital requirements and FINRA/SEC filing triggers.